The CAM path is the route by which quote-build, in the Claude for Manufacturing plugin, times operations from Fusion toolpaths. It runs when three conditions hold: Fusion is connected with its Manufacturing workspace, a confirmed geometry estimate has a `document_ref`, and cutting data exists either in the Plant context or as a named Fusion tool library. Without Fusion Manufacturing, only the feature path (calculation from cutting data) runs, and the internal sheet states that. The skill says to read `design-space-explore/reference/cad-adapter.md`, which covers the connector calls and the behaviors that break them, before the first call.